The biggest productivity win, in the words of Rakuten's Yusuke Kaji as reported in July 2026, was no longer having to jump in and steer an agent mid-run. Tasks that truly required a person held at a focusable level even as overall task volume rose. Kaji added that agents carrying memory recalled the errors of earlier sessions and did not repeat them. The win he described came from Claude Fable 5.